After a long afternoon fixing a race condition with Claude Code, Olu checked the notes Claude keeps for itself between sessions and found nothing new. He wondered whether something had broken.

This is how auto memory in Claude Code is designed to work. Claude leaves out whatever it can work out from the codebase, and that includes architecture, file paths and debugging fixes like Olu's. It also omits anything already stated in his CLAUDE.md files, the instruction files he writes himself.

A session that ends with no saved note is normal. Claude decides whether to record something by asking whether the information would help in a future conversation. A correction Olu gives about how he prefers to work is the kind of thing auto memory is meant for; a fix already visible in the repository is not.